**The issuer appears twice in a Claude sign-in**

`iss` shows up in two places during Sign in with Claude (beta), and both must hold `https://identity.anthropic.com/users`. The first is the callback's query parameter, which arrives URL-encoded as `https%3A%2F%2Fidentity.anthropic.com%2Fusers` and must match exactly once decoded. The second is the claim inside the ID token, the signed JWT that describes the user. The redirect itself comes from `auth.claude.com`, but that host is not the issuer value to compare against.